When a change reaches a Claude organization from an identity provider (JumpCloud, Okta or Microsoft Entra ID, for example) by way of SCIM directory sync, the Compliance API Activity Feed gives it a dedicated actor type. The record's `actor` holds `directory_id` and `workos_event_id`, plus `idp_connection_type`, which may contain a value like `AzureSCIMV2` or `OktaSCIMV2` or may be null. Such changes have `actor.type` set to `scim_directory_sync_actor`.